Every public method of a Ruby garden-centre loyalty bot carries a checked signature, and several of them accept a chat message. The upgraded SDK builds messages without trouble, but the checker refuses to let them into those methods.

The checker is Sorbet, and the cause is a change in Ruby SDK v2 for Claude API version `2026-10-21`. `Anthropic::MessageParam` became a union of `UserMessageParam`, `AssistantMessageParam`, and `SystemMessageParam`, and as a Sorbet type it no longer accepts an instance. `Anthropic::MessageParam::Variants` is the type that covers the three classes, with `BetaMessageParam::Variants` for beta messages.

```ruby
sig { params(message: Anthropic::MessageParam::Variants).void }
```

Signatures that mention `MessageParam::OrHash` need editing too, since that name is gone. Each of the three role classes has its own `OrHash`.